Consistent quality across Claude-powered applications, and an easier path to establishing best practices, are the benefits Anthropic attributes to keeping prompts in a shared library that team members can access and work on together. That library, which centralizes how prompts are developed, refined, and standardized across an organization, comes from the shareable prompts feature of the Anthropic Console.